**Q: How do I add my own slash command from a Claude Code mod? A minimal example would help.**

Two JavaScript hooks are enough: one registers the command in `session.start`, and one handles `command.run` for its name. This pair adds `/standup`, with an optional number of days:

```javascript
on('session.start', async ($, e, next) => {
  await $.command.register({ name: 'standup', description: 'Summarize what changed today', argumentHint: '[days]' })
  return next(e)
})

on('command.run', { command: 'standup' }, async ($, e) => {
  return { text: 'Summary for the last ' + (e.args || '1') + ' day(s): ...' }
})
```

The object `{ command: 'standup' }` is a matcher, and it stops other commands from reaching your hook. Notice that the first hook ends with `return next(e)` while the second never calls `next`. The command has no behavior apart from what your mod supplies. Choose a name that no built-in command uses, because registering a taken name throws.